**Compacting a conversation that runs in a message thread**

To compact a conversation held in a message thread, look to compaction at a token threshold. One form of this threshold compaction is accepted by threads on three platforms: the Claude API, Claude Platform on AWS, and Claude in Microsoft Foundry. Asking for a summary at a moment your code picks is not an option for threads. That capability, on-demand compaction through the `compaction` parameter and the `compact-2026-09-04` beta header, is unavailable with message threads.